**Memory tool plus context editing: two prompts to save**

The memory tool and context editing (beta), used together on the Claude API, come with two cues for Claude to save information. The first is from the memory tool, which tells Claude to save its progress while it works. The second is from the API, which warns Claude to save important information as the context approaches the clearing threshold. Claude Opus 5.6 and Claude Sonnet 5.6 do not receive the API's warning. On those models, test whether Claude stores what it needs before content is cleared.